# Briefing: getting text out of Claude in a language with no official SDK

**To:** the developer writing our Claude Messages API client
**Subject:** the two reply shapes to support

Our language has no official SDK, which is one of the two situations where raw HTTP, as shown in Anthropic's cURL examples, is the way to call the Claude API. The other is a developer who needs raw HTTP requests as such. Your client has to extract text from two kinds of reply.

**Non-streaming replies.** Model the JSON with three parts: a `content` array whose elements are blocks with a `type`, a `usage` object holding `input_tokens` and `output_tokens`, and a top-level `stop_reason`. To collect the text, walk the array and keep blocks of type `text`. This `jq` command, run on a cURL reply saved in `$response`, does the same thing and can serve as a reference for your output:

```bash
echo "$response" | jq -r '.content[] | select(.type == "text") | .text'
```

It emits the text of every text block and skips the other types.

**Streaming replies.** These arrive as Server-Sent Events, and a text block is spread over three event types:

```
data: {"type":"content_block_start","index":0,"content_block":{"type":"text","text":""}}
data: {"type":"content_block_delta","index":0,"delta":{"type":"text_delta","text":"Hello"}}
data: {"type":"content_block_stop","index":0}
```

The opening event declares a block of type `text` with an empty string. The words come in `content_block_delta` events, inside a `delta` whose `type` is `text_delta` and whose `text` field holds them. `content_block_stop` marks the end of the block.